# Glossary: terms behind comment-related refusals on the Security posture page

These entries cover the Security posture page in claude.ai, where members save attestations on controls.

**Attestation.** A value saved on a control. It can have a comment and an end date.

**Accepted risk and reason.** The words that the refusal messages substitute for "attestation" and "comment" when the item is an accepted risk on an automatic control or an information-only control. Where the confirmation for clearing mentions the comment, it likewise says "reason."

**Hidden comment.** A stored comment that the page does not display. Data-handling settings prevent some organizations from saving comments, and a comment saved before those settings applied stays with its attestation out of sight. No member of the organization can read it on the page, in the report downloaded from the page, or through the Compliance API. The related message reads "This control's attestation has a comment that this page no longer shows for your organization," and it asks the reader to contact the Anthropic account team before clearing.

**Refused save.** A save that the page blocks on purpose, because saving might delete a comment the member cannot see. The attestation stays as it was, and the Activity Feed records nothing for the attempt.

**Renewal.** Saving an attestation again with the same value. The page refuses it exactly as it refuses a switch to another value.

**End date.** The date on which an attestation ends. A refused renewal leaves it unmoved, so it can arrive while a member waits for an answer. Anthropic then keeps storing the ended attestation and its comment, and the refusal continues.